**`include_inherited` on Get Slack Channel**

`include_inherited` is an optional boolean query parameter of the Claude API's beta Get Slack Channel endpoint for Claude Tag. With the value `true`, the response's `settings` object holds what applies in the channel after the settings levels above it are taken into account, and every member of `sources` names the level that a value comes from.

```
GET /v1/organizations/claude_tag/slack_channels/{id}?include_inherited=true
```

If one of those settings levels could not be read, the request fails with HTTP 503 and does not resolve against that level.